Planning a migration at a bowling-alley franchise, a developer estimates one deployment to move a live tunnel onto the company's outbound proxy. The league-scores MCP server is reached from Claude Enterprise through a running MCP tunnel stack installed with Helm, and the forward proxy has been added under `networkPolicy.egress.mcpServers` in the chart's egress policy.

The plan needs two changes. That `mcpServers` entry is temporary. A second change removes the pods' direct route to Anthropic: it gives `networkPolicy.egress.anthropic` the forward proxy's IP ranges and port, removes only the proxy from `mcpServers`, and is applied to the running stack.

Between the two sits a check. The tunnel client's `doctor` command, run on each pod, must show that the pod uses the forward proxy. A tunnel client lacking the proxy's address connects directly and loses its connection once that route closes, so the second change waits for every pod.